**Batch action failure handling in `computer_toolset_20260801`**

A batch action in Claude Platform's computer use toolset is a set of several member `tool_use` blocks in one turn. Its first failure ends execution. Your application leaves the later blocks unrun, because they were planned on the assumption that the earlier actions succeeded. Each of them still receives a `tool_result` with `is_error: true` and this exact content:

```json
{
  "type": "tool_result",
  "tool_use_id": "toolu_01Sb4g7TkY9wLu3pX6zM8eQc",
  "toolset_name": "computer",
  "content": "Not executed: an earlier computer action in this turn failed.",
  "is_error": true
}
```